**Q: If I enable auto-allow in the Claude Code Bash sandbox, will Claude be able to `git push` without checking with me? I'd like to keep a say over pushes.**

You can set a permission rule for that. Auto-allow lets Claude Code approve most sandboxed Bash commands with no prompt, but Claude Code can still ask about or block sandboxed commands that match a Bash deny rule or an ask rule. An ask rule for pushes looks like this:

```
Bash(git push *)
```

With that ask rule in your permission settings, Claude Code can still prompt you before a sandboxed `git push`, even though auto-allow is on. Bash deny rules are the other exception: a sandboxed command that matches one can still be blocked rather than auto-approved.